Years of written procedures at a logistics firm sit in Guru, and the training lead, Oksana, has no wish to move them. She asks whether the place where her company keeps its documentation can be linked to the Operations plugin in Anthropic's knowledge-work-plugins repository.

Documentation tools fall under the plugin's knowledge base category, written in its files as `~~knowledge base`. That token is a placeholder for whichever tool of this kind the user connects. Two servers are included for the category: Notion and Atlassian (Confluence). Guru and Coda are listed as other options. Oksana's tool is thus a named alternative, though not one of the included servers. Because the plugin is tool-agnostic and any MCP server in a category works, she can connect an MCP server for Guru and leave the procedures where they are.